An organization on Claude Platform (the Claude API) that keeps data in customer-owned storage should account for a limit when it reviews its Compliance API Activity Feed. The feature that reports Anthropic employees' views of prompt and response content holds no record for data in that storage. Customer-owned storage on Claude Platform is one of the listed exclusions of that feature, Access Transparency.